What comes next after the workspace exists? That is the open ticket for a developer whose service writes captions for stock photos. The app has no approved identity yet, and she has seen two different sets of instructions.

Both are right, for different cases. On Claude Platform, an application that would answer No about its end users and holds its key and bucket needs one approved user profile for Enterprise Frontier Safeguards (EFS). With none approved yet, the deciding detail is whether the Claude Console asked about end users.

- **The Console asked:** answering **No** with EFS selected creates or selects the user profile. Its ID is on the **User profiles** page, and Anthropic's approval is still to come.
- **The Console didn't ask:** create an `application` user profile yourself, then request EFS approval for it.

The second route also applies when EFS was turned on with the Admin API.